Logging why Claude Opus 5.6 declined a request takes two steps: confirm that a safety classifier refusal occurred, then look up its category. In Python, the first step compares the stop reason on the Messages API response.

```python
response = client.messages.create(...)

if response.stop_reason == "refusal":
    # Handle refusal appropriately
    pass
```

The second step uses `stop_details.category`, written `StopDetails.Category` in the C# and Go SDKs and `stopDetails.category` in the Java and PHP SDKs.